Why isn't an index being used, and what does an EXPLAIN plan show? Questions like these, along with ones about IntersectScan, PrimaryScan, slow queries and query performance in general, are assigned to a single skill in the Couchbase plugin for Claude. Its purpose is diagnosing slow Couchbase SQL++ / N1QL queries and tuning them, and its name is `couchbase-query-optimizer`.